# How to Run a First Design Drift Review in Claude Cowork

This procedure has Claude flag the places where shipped screens and open pull requests (PRs) stray from your design system. It is a Claude Cowork use case of about 15 minutes.

**1. Add the Design plugin if you can.** If your admin manages plugins and it has not been made available, move on. The prompt in step 4 works without it.

**2. Connect your tools.** Each tool needs its own connector, and you control permissions and access.

| Connector | Role in the review |
|---|---|
| GitHub | Reads open PRs that touch UI and posts the drift report as a review comment |
| Figma | Supplies the published library as the source of truth for tokens and components |
| Slack (optional) | Posts the daily drift summary to the design-system channel for triage |

**3. Prepare a working folder.** Drag production screenshots, the PR diffs under review, your tokens file and the component inventory into one folder on your machine, then grant Claude access to it in the Claude desktop app. Claude reads from this folder and saves the drift report into it. If design QA is a regular job for you, create a project from the folder so your system source stays attached.

**4. Send the prompt** with that folder as the working folder:

```text
Review the shipped screens and open PRs in this folder against our design system. For each one, list every place it drifts from our tokens, components, spacing, or interaction patterns, rate the severity, and suggest the system-compliant fix. Skip anything that already matches.
```